**Q: So I ran my benchmark in two fresh Claude chats, same prompt, and one item flipped from fail to pass. Did something improve? And can I throw out the worse table?**

Nothing improved, and you should keep both tables. The Claude Academy course AI Fluency for Scientists (beta) explains that when nothing changed between two runs, any item that changed is noise. The course notes that Claude doesn't give exactly the same answer twice, so some variation can appear without a cause. Together, the two pass/fail tables are your baseline for the next time a new model comes out, showing how much the result moves when conditions are identical.